**Can Claude look through our company's own data instead of just the web?**

*Our internal information is spread over a bunch of tools we've connected to Claude. Is there one feature that searches across all of that, or do I have to go tool by tool?*

The feature you want is Enterprise Search. It searches across your organization's connected data sources from within Claude, so you don't have to leave Claude and look in each place separately. Its scope is the organizational sources that have been connected. That makes it different from Claude's web search, which is a real-time search of the web that supplements Claude's knowledge with current information. For internal material, use Enterprise Search, and for current public information, use web search.